Before a board meeting, a finance manager named Ingrid needs a finished summary built from several files and message threads. She also needs to check any statement in it, because a director is likely to ask where a figure came from.

Anthropic says Claude Cowork, its knowledge work agent in the Claude desktop app, carries multi-step tasks through to real deliverables, with citations back to the actual files and messages. Both halves matter to Ingrid. The task has several stages, and Claude Cowork takes it through to the document she needs instead of stopping at an answer. The citations point to the files and messages themselves, so she can go back to the original item behind a statement. Anthropic described these abilities in its June 5, 2026 article introducing "The Claude Cowork product guide."